**I allowed `python report.py` after reading the file, yet different code ran. Bug?**

That can happen by design in a Claude Managed Agents session with async tools. Your `user.tool_confirmation` covers the call's input, here the command text. It doesn't cover `report.py`'s contents, other files, the shell's working directory or shell variables. The agent keeps working while an approval is pending, so another call can edit the file or change directory between your review and the run.

Ordering isn't guaranteed by approvals either. A call that you allow can start while an earlier call is still waiting for its answer, so approving the second of two pending calls can run it first.